**A parts catalog too big to send every time**

Marek maintains the support assistant for a bicycle parts supplier. His first version sent the company's entire library of fitting guides to Claude with every customer question. Replies were slow, and each request was expensive.

The pattern that fits is retrieval-augmented generation, or RAG: retrieving only the documents that match a user's question and having Claude answer from them. When a customer asks how to fit a chain, Marek's app first searches the library for guides about chains. It then sends the Claude API only the few guides it found, along with the customer's question.

RAG addresses exactly the symptom Marek saw. Sending thousands of articles with each question makes every request to Claude slow and expensive, while sending a handful of matching articles keeps each request small.